Two colleagues disagree during a code review. Leo measured a large score gain from a custom summarizing prompt when his agent condensed its history early and often. Wen raised the threshold, saw a much smaller gain, and proposes deleting the prompt.

Both observations match how server-side compaction behaves in the Claude Messages API (beta `compact-2026-01-12`). Compaction summarizes the conversation when input tokens reach the `trigger` value, and the `instructions` field of the `compact_20260112` edit controls what the summary keeps. The benefit of custom instructions scales with how often compaction fires. It is largest at low triggers, where a single question may compact several times, and smaller at the 200K input-token trigger of the Claude Cookbook's agentic search harness, which runs `claude-sonnet-5-5`.

Wen should keep the prompt. At either setting it is cheap insurance against the agent losing the original question and the answer format.